A developer of a subtitle-timing tool likes to debug with the agent's commands running on her own workstation, next to her sample video files. Production runs belong in the company's AWS account. She expects to maintain two copies of the agent, one per location.

One agent is enough with Claude Managed Agents on Amazon Bedrock, currently in beta. The agent's built-in tools, called its agent toolset, run in a sandbox, and the sandbox is chosen for each session. It can be in her own AWS account or on her own machine.

She makes the choice when creating a session, by setting `environment_id` to an Amazon Resource Name (ARN). For the AWS account, that is the ARN of her AgentCore Runtime or one of its endpoints. For the workstation, it is her Amazon Bedrock project's self-hosted environment ARN.